A click may arrive for `ref_3` after the tab has navigated and your application has lost any node for that tag. The Claude API won't catch this, since the mapping from tags to nodes lives in your code. Reply with an error result whose text resembles `Error: ref_3 is stale or not found on the current page. Re-read the page to get fresh references.` A new page read follows from Claude, on `claude-sonnet-5-5` or another supported model. This is how the browser use tool, `browser_toolset_20260801`, handles stale element references.